**Quick access shortcut** is the Claude Desktop setting on Mac that determines which keys open quick entry, the feature for reaching Claude from any app. It has three options: Double-tap Option, which is the default; Option + Space; and a custom keyboard shortcut. The setting is in **Settings > Desktop app**, or in **Settings > System** under **This computer** in the older Settings layout.